Which check stopped a Claude Code tool call, or forced a permission prompt, can be read from a `category` value such as `"auto_mode_block"`, `"hook"`, `"permission_rule"`, or `"managed_policy"`. A call that didn't run is marked by a `decision` of `"reject"`, and `reason_code`, `rule_source`, `tool_name`, and `tool_use_id` complete the key attributes. Two limits apply: not every call produces this record, and it is available only from sessions on v2.1.307 through v2.1.311 that still send it. The OpenTelemetry event is named `safety_event`.